An insurance-quote agent's cluster update finishes with a success message, yet the pods are still running last release's containers. The developer reruns the command, gets another success and sees the same old images.

This symptom matches a known trap in upgrading self-hosted Claude Managed Agents on Kubernetes. A Helm values file can name images explicitly through `image.tag`, `image.reference` or `image.references`. When the values files are copied into the new release's directory, those settings still name the old images. The old images then keep running even if Helm reports success.

To fix it, the developer searches every copied values file for those three keys. That covers the server file `cma-server-values.yaml` and each sandbox file, such as `cma-values.yaml`. Wherever one is set, it must point to the new images, which were built from the new archive and tagged with its release number.